**Q: Rules for `mount_path` on Bedrock S3 resources? Can I use `/mnt/workspace`?**

For `s3_mount` and `s3_object` resources in the beta Claude Managed Agents Create Session request on Amazon Bedrock, `mount_path` must be under `/mnt/` and use only letters, digits, `.`, `_`, `-` and `/`. It can have no empty, "." or ".." segment and no trailing `/`. The limit is 1024 characters in total and 255 per segment, a segment being the text between two slashes or after the last one.

The `/mnt/workspace` rule depends on the type. An `s3_mount` folder cannot use `/mnt/workspace` or anything under it, so choose something like `/mnt/data`. An `s3_object` path is the full file path, name included, and may sit under it, as in `/mnt/workspace/input.csv`, but cannot be `/mnt/workspace` itself.